`@anthropic-ai/claude-agent-sdk/testing` is an alpha entry point that version 0.3.345 of the Claude Agent SDK for TypeScript added. It exports `runSessionStoreConformance`, which is for testing a `SessionStore` adapter. The export is not tied to one test framework and works in any test runner. Its status in that release was alpha.

```ts
import { runSessionStoreConformance } from '@anthropic-ai/claude-agent-sdk/testing';
```